**Q: My understanding is that Claude Code lets me push a skill that's already running into the background, and that a skill can opt out of that. Have I got it right?**

Yes, within limits. Claude Code 2.1.337 added "Run in background" for a running skill, and it is offered in Desktop, cloud and Remote Control sessions. The exception is third-party providers, where the option isn't available.

The opt-out lives in the skill's frontmatter, the block of settings that belongs to the skill. Setting `background: false` there keeps the skill in the conversation:

```yaml
background: false
```

So two things decide the outcome: the kind of session and provider you are on, and whether the skill's frontmatter carries that line.